`/ship` in Claude Code can do three things as you before Claude reviews the change: commit your changes, push the branch, and open the pull request. If you run it while on the default branch, it makes a new branch and switches your checkout to that branch. Exceptions exist; for example, `/ship` doesn't commit in a public repository, and it neither commits nor pushes when someone else's pull request is open for the branch.